An empty period in the Compliance API's access records doesn't establish that compliance data went unqueried. Most calls to the Compliance API add an entry to the Activity Feed, yet certain calls add none, even when they complete successfully. Keep this limit in mind when reviewing gaps in the activity type that tracks such access, `compliance_api_accessed`.